**Where does a mod's pane go in the Claude Code VS Code extension?**

*Sometimes my pane sits next to the chat and sometimes above the input. What decides that, and can my hook know?*

The width of the chat panel decides. At 800 pixels or wider, panes dock beside the conversation. In a narrower panel they draw above the prompt box, and a pane there shows 12 rows before it starts to scroll.

Your `ui.render` hook can read the layout from the event. For a docked pane, `e.props.placement` is `'dock'` and `e.viewport.isFullscreen` is `true`. For a pane above the prompt box, `e.props.placement` is `'inline'`:

```javascript
const compact = e.props.placement === 'inline'
```

Passing `rows` or `columns` to `$.ui.open` won't alter the size, since the extension ignores both.